**Q: Our team uses Delinea, and I'm fairly new to Claude. Is there some kind of add-on that connects the two?**

Yes. The Claude marketplace lists a plugin named Delinea Secret Server, at claude.com/marketplace/plugins/delinea-secret-server. Its listing says it lets you "Work with Delinea Secret Server and the Delinea Platform from Claude." Although the plugin's name mentions only Secret Server, the description covers both Secret Server and the Delinea Platform. The tasks that the listing names are finding and using secrets without exposing passwords, running SQL reports, and managing folders, users, groups, roles and access requests.